A backend developer keeps a notes file with his favorite review instructions and pastes them into Claude Code before each merge. He wants a reusable reviewer instead.

A custom subagent fits: a specialized assistant that runs in its own context window and is defined by one Markdown file. The file has two parts. YAML frontmatter between `---` markers at the top holds metadata and configuration. The Markdown after the closing `---` becomes the system prompt that guides the subagent's behavior. He saves this as `.claude/agents/code-reviewer.md`:

```markdown
---
name: code-reviewer
description: Reviews code for quality and best practices
tools: Read, Glob, Grep
model: sonnet
---

You are a code reviewer. When invoked, analyze the code and provide
specific, actionable feedback on quality, security, and best practices.
```

Claude uses `description` to decide when to delegate. His pasted instructions belong in the body, below the second `---`. Because the file sits in `.claude/agents/`, it applies to this project.